Connecting a label like "negative" to the review that earned it gets simple when each request in a Claude Message Batch is numbered after its input. In Python, `enumerate()` provides the number at build time. Later, a dictionary keyed by the returned identifier holds the answers, filled through `results[result.custom_id]` and read with `sorted(results.items())`. The field that carries the number both ways is `custom_id`.

```python
requests = [
    Request(
        custom_id=f"classify-{i}",
        params=MessageCreateParamsNonStreaming(
            model="claude-haiku-5-5",
            max_tokens=1024,
            output_config={"effort": "low"},
            messages=[{"role": "user", "content": f"Classify as positive/negative/neutral (one word): {text}"}]
        )
    )
    for i, text in enumerate(items_to_classify)
]
```